**Project planning brief: where and on which models a thinking tool agent is supported**

A team that plans an agent on Claude Platform which reasons between tool calls can start from Anthropic's tutorial "Build an agent that thinks across tool calls". Its Python SDK sample fixes one configuration:

```python
response = client.messages.create(
    model="claude-opus-5-6",
    max_tokens=16000,
    thinking={"type": "adaptive", "display": "summarized"},
    system=SYSTEM,
    tools=[get_record],
    messages=messages,
)
```

Here `SYSTEM` is the system prompt, `get_record` is the tool definition and `messages` is the conversation. The `"summarized"` value is there so that thinking blocks, which carry Claude's reasoning, have text the program can print.

**Status.** The feature is stable. It is eligible for zero data retention (ZDR), and restrictions apply to Covered Models.

**Platforms.** Each of these is marked stable:

- Claude API
- Amazon Bedrock
- Amazon Bedrock (bedrock-runtime)
- Claude Platform on AWS
- Claude Models on Google Cloud (Anthropic managed)
- Claude Models on Google Cloud (Google managed)
- Microsoft Foundry

**Models.** The sample uses Opus 5.6, but the tutorial lists twenty supported models in five families:

| Family | Model IDs |
|---|---|
| Fable | `claude-fable-5-2`, `claude-fable-5-1`, `claude-fable-5` |
| Mythos | `claude-mythos-5-2`, `claude-mythos-5-1`, `claude-mythos-5`, `claude-mythos-preview` |
| Opus | `claude-opus-5-6`, `claude-opus-5-5`, `claude-opus-5`, `claude-opus-4-8`, `claude-opus-4-7`, `claude-opus-4-6`, `claude-opus-4-5-20251101` |
| Sonnet | `claude-sonnet-5-6`, `claude-sonnet-5-5`, `claude-sonnet-5`, `claude-sonnet-4-6` |
| Haiku | `claude-haiku-5-5`, `claude-haiku-4-5-20251001` |

Two IDs carry a date suffix, `claude-opus-4-5-20251101` and `claude-haiku-4-5-20251001`, and one, `claude-mythos-preview`, has no version number.